A junior developer at a sheet-music marketplace halted his own transposition agent, fixed the problem over lunch, and found that he could no longer release it. In the meantime, an administrator had halted the same agent.

With the built-in roles of a self-hosted Claude Managed Agents server, a pause set by an administrator can be lifted only by an administrator. When an administrator pauses an agent that a non-administrator had paused earlier, the pause passes to the administrator, which is what happened here. The same restriction follows any pause sent with the server API key, because that key counts as an administrator.

The junior developer isn't an administrator, so he has to ask one to unpause the agent.